`GetParticipantsList()` returns the participant user IDs in the Zoom Meeting SDK for Windows as an `IList<unsigned int>*`, which is read with `GetCount()` and `GetItem(i)`. It is called on the controller from `pMeetingService->GetMeetingParticipantsController()`. The Zoom plugin's Custom UI example in Anthropic's knowledge-work-plugins repository loops over the list, stopping at a `MAX_GALLERY` cap, to build gallery elements.

```cpp
IMeetingParticipantsController* pParticipants =
    pMeetingService->GetMeetingParticipantsController();
IList<unsigned int>* pUserList = pParticipants->GetParticipantsList();

for (int i = 0; i < pUserList->GetCount() && i < MAX_GALLERY; i++) {
    unsigned int userId = pUserList->GetItem(i);
}
```